# Design note: why the remote session export runs on a schedule

**Context.** The exporter copies remote session transcripts (cloud sessions such as Cowork) and chats for a Claude Enterprise organization through the Compliance API. A one-time or on-demand pull was considered and rejected.

**Deletion is final for this API.** The remote session endpoints stop returning a session once it is deleted, and the transcript cannot be recovered through the Compliance API. The session endpoints are read-only for both local and remote sessions, so the exporter itself cannot delete anything through them.

**There is no fixed deadline to plan around.** Remote transcripts have no default retention period, yet they disappear along with related objects. A cloud session that Claude started from a chat is deleted with that chat, even when the organization's custom conversation retention period is what deletes it. Deleting a scheduled task deletes the sessions its runs started.

**Claude in Chrome widens the scope.** Side-panel conversations in this browser extension can be stored as `cowork_remote` sessions or as chats. Retention can remove them before export, and the API returns no message content for a remote session or chat that the user has deleted. Since no field marks either object as coming from Claude in Chrome, the exporter takes all `cowork_remote` sessions and all chats.

**No deduplication across chats and sessions.** A chat can carry on in a remote session, and each may hold content absent from the other. Both are stored.

**Timestamps are not enough for Claude Duet.** These sessions, returned in beta with a `product_surface` of `claude_duet`, can receive new messages with no change to `updated_at`.

**Decision.** The exporter runs at a regular interval and periodically refetches Claude Duet transcripts regardless of their timestamp.